Statefulness is built into sessions: their transcripts persist, and they go away when you delete them. Apart from self-hosted Managed Agents under Legacy ZDR, the product is not eligible for zero data retention (ZDR). It has no HIPAA eligibility either, and no sub-feature is exempt from that. These terms apply to the `/v1/sessions`, `/v1/environments` and `/v1/agents` endpoints of Claude Managed Agents (beta).